Chatbase was expanding into Shopify integrations at the time of Anthropic's case study on its use of Claude. The aim was to help its AI agents serve as shopping assistants for e-commerce customers. The case study presented this move as a demonstration that the platform adapts to different business needs through simple instruction changes.